**The lifecycle and prerequisites of a Sign in with Claude integration**

Signing in with Claude is offered as a Beta Service. That term means prerelease software, provided under your agreement with Anthropic, such as the Commercial Terms of Service, and under the Service Specific Terms. During the beta, endpoints, parameters, and behavior can change, and the service might not be suitable for production use.

An integration proceeds through six steps. The first three take shape around the Claude Console and produce an OAuth app: you choose a client type, create the app, and set up client authentication, which is how the app proves its identity. The fourth step is writing the sign-in code that uses the app. The fifth is testing, and the sixth is publishing.

Before the first step, confirm where the app will live. It belongs to a Claude Console organization rather than a claude.ai organization, and that organization must be on the first-party Claude API at `api.anthropic.com`. A team that reaches Claude only through a cloud platform creates a separate organization on the Claude API to hold the app. The person creating it needs the Admin role there.

Apps with a back end, a server that you run, carry one more prerequisite: a credential. Such an app is a confidential client, and it authenticates with either a client secret created in the Console or a signed JWT issued by an identity provider such as AWS, Google Cloud, or Kubernetes. Linked billing can be added only to this client type.

The third step is not universal. A desktop, mobile, or CLI app that has no back end is registered as a public client. Because it sends no credential, it moves straight from app creation to the sign-in code.